CodeRabbit runs AI code review on every pull request (PR), with the goal of catching critical bugs before they reach production. The review is agent-agnostic, meaning that it is not tied to one particular agent. CodeRabbit's Claude Marketplace listing claims that this is "the most thorough" such review and that it catches critical issues that others miss.